Scrolling through autocomplete on the request builder, the author of a Rust command-line changelog tool looks for the place to attach an answer shape. The tool should turn commit messages into typed entries, and the author expects to set that alongside the model and token limit.

For typed structured outputs, the Claude Rust SDK puts it elsewhere. The builder carries the model, `max_tokens` and messages, while the output type is named as the type parameter of `parse()`:

```rust
#[derive(Debug, Deserialize, JsonSchema)]
struct Entry {
    summary: String,
    breaking: bool,
}

let params = MessageCreateParams::builder()
    .model(Model::ClaudeOpus5_6)
    .max_tokens(1024)
    .messages([MessageParam::user(commit_text)])
    .build();
let response = client.messages().parse::<Entry>(params).await?;
```

From `::<Entry>`, the SDK takes the type's schema, transforms it, and sends it to the Claude API as `output_config.format`, the request field for JSON outputs. The deserialized `Entry` is then available through `response.parsed_output?`.